Route B is the scale-out option in Binder Gauntlet, Anthropic's Claude Code skill for miniprotein binder design. Each GPU step is submitted as a batch job to a Kubernetes or Slurm cluster. Claude Code runs wherever `kubectl` or `sbatch` runs, writes and submits one job per tool per batch, reads the logs and result tables, and decides what to run next. The brief and checks stay the same. The guide says the route is documented in `cluster/README.md` but has not yet been run on a customer's own cluster, and advises moving to it after the single-machine Route A has proven the user's `TOOLS.md` tool instructions.